# Five mistaken beliefs about upgrading to `anthropic` Python SDK 1.x

**"Only async code has to worry about raw responses."** The `.with_raw_response` accessor, which returns a response object instead of just the parsed result, breaks on the sync client as well. `r.parse()` behaves as before there, but the attribute `r.text` is now a method, `r.text()`, and `r.content` is replaced by `r.read()`.

**"The return type is still `LegacyAPIResponse`."** That was the 0.x class on both clients. Version 1.x returns `APIResponse` from sync clients and `AsyncAPIResponse` from async ones. An import or annotation of `anthropic._legacy_response.LegacyAPIResponse` is switched to `anthropic.APIResponse` or `anthropic.AsyncAPIResponse`.

**"`.with_streaming_response` must have changed in the same way."** It did not. That accessor was returning `APIResponse` / `AsyncAPIResponse` already in 0.x, and `.with_raw_response` has joined it. Code built on `.with_streaming_response` is left untouched.

**"Every `r.http_response.json()` needs rewriting."** In 0.x, `r.http_response` was the only path to JSON and to iterators such as `r.http_response.iter_bytes()`. The 1.x classes put `r.json()`, `r.iter_bytes()`, `r.iter_text()` and `r.iter_lines()` on the response itself, yet the older path continues to work. Converting it is a matter of preference.

**"Amazon Bedrock users keep Text Completions."** The removal of `client.completions.create()` reaches `AnthropicBedrock` too. The `Completion` types and the constants `anthropic.HUMAN_PROMPT` and `anthropic.AI_PROMPT` are gone along with the method, and the calls move to `client.messages.create()`.